Code that handles 400 responses from the beta Create Bundle Credential endpoint of Claude Tag, which adds a secret for an outside service to a Bundle, will see codes about Bundles and credentials, such as `bundle_on_call` and `credential_limit_exceeded`. The same status also covers two codes whose names begin with `cmek_`. Either may appear in `error.details.error_code`: `cmek_operation_unsupported` or `cmek_not_ruled_out`.